Attorney mental impressions, credibility methodology and legal exposure analysis are three kinds of content that must stay out of an investigation summary written for HR. The rule covers the HR version drafted from a privileged investigation memo in Anthropic's Employment Counsel plugin (`employment-legal`), published in the claude-for-legal GitHub repository. It appears among the instructions of the skill that produces those summaries, `investigation-summary`.